Priya owns her architecture firm's Claude Team plan. For months she has emailed zip files of useful Claude add-ons to new hires, and half the staff never install them. A plugin marketplace replaces that routine. Owners of Claude Team and Enterprise plans create a marketplace, add curated plugins to it, and control exactly which plugins members can see and use. Priya does this in Organization settings > Plugins & skills, after confirming that Cowork and Skills are both enabled for the organization, since marketplaces require them. The plugins she distributes appear in chat (on the web and in the Chat tab of Claude Desktop) and in Claude Cowork. They also reach Claude Code sessions, provided the member signs in to Claude Code with the same Claude account.